**Q: I assumed Claude in Slack only does something when a person pings it. We want a weekly status report waiting for us at the start of the week. Does someone have to remember to ask every time?**

No one has to ask each week. Claude Tag, which is Claude working in your team's Slack channels with its own accounts in your tools, accepts standing work and runs it on its own. Your case is a typical one: a Monday-morning routine can post its report before anyone opens Slack. Tagging Claude in a message is one way to give Claude Tag work, and handing it a recurring job like this is another. Claude Tag is available on Team and Enterprise plans.